**Making GIF shapes less plain**

A star gets a glow when a larger, semi-transparent copy is drawn behind it, and it gains complexity when a smaller star sits inside it. A bare circle improves with highlights, rings or patterns. Shapes can also be paired, as in stars plus sparkles or circles plus rings, and a gradient background from the helper `create_gradient_background` adds depth. All of these techniques are recommended by slack-gif-creator, Anthropic's skill for creating animated GIFs optimized for Slack.